An operations administrator at a property management company runs a maintenance-ticket server for AI tools. It rejects unauthenticated calls with a bare 401, and connecting apps have no clue where to look for sign-in information.

The Model Context Protocol (MCP) specification 2026-07-28 requires MCP servers to make their Protected Resource Metadata (the RFC 9728 document that names their authorization servers) discoverable. A server MUST implement one of two mechanisms:

1. **WWW-Authenticate header:** when returning `401 Unauthorized`, include the resource metadata URL in the `WWW-Authenticate` HTTP header under `resource_metadata`, as described in RFC 9728 Section 5.1.
2. **Well-known URI:** serve the metadata at a well-known URI as specified in RFC 9728.

One of the two satisfies the server's obligation, because MCP clients have to support both. The administrator can add `resource_metadata` to the 401 responses or publish the document at a well-known address.